**Will `speed` carry over if I only send the new model ID?**

*I figured updates merge, so my fast agent stays fast and I can fix the system prompt afterward. Correct?*

Neither assumption fits Claude Managed Agents (beta). Moving to a new model replaces the entire `model` value, so send it as an object containing the new model's ID and every setting you chose, such as `effort` or `inference_geo`. Fast mode, which runs at premium prices, continues only if that object has `"speed": "fast"` and the new model supports fast mode. Omit `speed` and it becomes `"standard"`.

Put your prompt changes in that same update. Do the same with any change to the advisor, the second model that the agent consults, since the two models must form a valid pair once the update is applied.